`evidence_against`, the supplier-caused flag's list of contradicting evidence in the claude-for-manufacturing plugin, triggers different behavior depending on whether it is absent or empty. When the field is absent, `supplier-quote-request` blocks. When the field is present and empty, the skill degrades, which means that it proceeds and states that no contradicting evidence was found. The flag itself is emitted by `root-cause-capa`.